**Disabled `inline_agents` requires a non-empty list**

Setting `inline_agents` to `{"type": "disabled"}` in Claude Managed Agents (beta) comes with a condition: the same `subagents` or `workflows` setting must have at least one agent in its `predefined_agents` list. With an empty list, the request fails with a 400 error. On an update, the server checks the settings as they stand after the update. The rule concerns `multiagent` blocks of type `multiagent_20261001`, which is not available on Amazon Bedrock.